**Q: I was under the impression that Git for Windows is mandatory for Claude Code on a PC. Do I really have to install it, even if I use WSL?**

No, it isn't mandatory. On native Windows, Git for Windows is optional but recommended, because it lets Claude Code use the Bash tool to run shell commands. If you leave it out, Claude Code uses PowerShell as its shell tool instead.

WSL setups do not need Git for Windows, so you can skip it if you run Claude Code inside WSL. For a native Windows setup where you want the Bash tool, download it from https://git-scm.com/downloads/win.